Visitors to a natural history museum can question a chat guide on their phones, and the curators want every answer kept to three sentences and aimed at ten-year-olds, starting with the first question of the visit.

In the Claude Messages API, the right place for a system instruction depends on when it should begin to apply. This rule covers the whole conversation from turn one, so it belongs in the request's top-level `system` field. The field's name varies by SDK: Ruby spells it `system_`, and C# and Go spell it `System`. In Python:

```python
message = anthropic.Anthropic().messages.create(
    model="claude-opus-5-6",
    max_tokens=1024,
    system="Answer in at most three sentences that a ten-year-old can follow.",
    messages=[{"role": "user", "content": "Why is this skeleton so big?"}],
)
```

An instruction that should start only partway through the visit goes elsewhere: on supported models, in a message with `"role": "system"` right after a user turn.